Proof that a dynamic workflow's output is good can't be drawn from its run events in Claude Managed Agents (beta). Consider a run that declared three phases, sent start and end events for only two, and then ended normally. That sequence is allowed: nothing is sent for a listed phase that never began. The two closed phases aren't confirmed as finished work either, because phase events only track which phase is open. The normal ending itself, `result.type: "completed"` on `workflow_run.status_ended`, means the workflow finished, not that the work passed.